Halfway through paging over a long list of her organization's Claude Tag Slack workspaces, a backend developer at a media company decides she wants the values that apply in each workspace, and she wonders whether she can change the request and carry on from where she stopped. She cannot. On the Claude API's beta List Slack Workspaces endpoint, a `page` cursor resumes only a request with the same `include_inherited`.

```
GET /v1/organizations/claude_tag/slack_workspaces
```

The `page` cursor marks where a listing continues, and `include_inherited=true` makes each workspace's `settings` hold what applies in it. A cursor obtained without that option does not resume a request that uses it, and the reverse holds as well. To switch, she begins a fresh listing with `include_inherited=true` and keeps that value on each later request that sends a `page` cursor.